Hema Thanki, on Anthropic's product marketing team, used Claude Tag (Claude inside Slack) during a feature launch to turn a Slack thread into a review-ready document in about 45 minutes. The thread ran to more than 15 messages and began when a sales rep asked for non-technical collateral explaining the feature to customers and prospects. She went through four versions with Claude and then shared the document with the feature's product lead for review, according to Anthropic's August 28, 2026 article.